`rtms.createWebhookHandler` is the `@zoom/rtms` function that lets an Express app handle Zoom RTMS webhook events. The partner-built Zoom plugin's RTMS SDK quickstart (anthropics/knowledge-work-plugins) enables `express.json()` and mounts the handler on a POST route, passing it a callback and the path `'/webhook'`. The callback returns early for anything except the three RTMS started events; otherwise it creates a client, registers `onTranscriptData` and joins.

```javascript
const RTMS_EVENTS = ["meeting.rtms_started", "webinar.rtms_started", "session.rtms_started"];

app.use(express.json());
app.post('/webhook', rtms.createWebhookHandler(({ event, payload }) => {
  if (!RTMS_EVENTS.includes(event)) return;
  const client = new rtms.Client();
  client.onTranscriptData((data, timestamp, metadata) => {
    console.log(`${metadata.userName}: ${data.toString('utf8')}`);
  });
  client.join(payload);
}, '/webhook'));
```